Gardeners using a plant-care app send two kinds of attachment: seed-catalogue PDFs and photos of wilting leaves. The Rust backend has a single helper that wraps every uploaded item as a document before passing it to Claude, and the developer wonders whether photos belong in that helper.

They need a different branch. After an upload through the Files API, the Anthropic Rust SDK has one block type per kind of file. A picture is referenced in a message with `ImageBlockParam::from_file_id`, while a document such as a PDF is referenced with `DocumentBlockParam::from_file_id`. The catalogue path stays as it is:

```rust
DocumentBlockParam::from_file_id(&file.id).into()
```

For a leaf photo, the helper switches to `ImageBlockParam::from_file_id`. Both kinds are uploaded through `client.files().upload(...)`, with no beta header, so the choice between image and document block is made when the message is built.